**Q: Isn't MCP just a new name for tool use with Claude?**

That's a common misconception. The Model Context Protocol (MCP) and tool use are complementary, but they are different concepts. Tool use is about Claude calling functions to accomplish tasks. MCP is about who provides those functions. Instead of you writing them, someone else has already implemented them in an MCP Server, a wrapper around an outside service such as GitHub. When Claude calls `get_repos`, that is tool use. When the schema and function for `get_repos` come from a GitHub MCP Server and not from your own code, that is MCP.